The treasurer of a housing cooperative has a mixed pile of records: a spreadsheet export, some notes in plain text, an annual report saved as a PDF from a word processor, and older statements that someone ran through a scanner. She wonders which of them she can load into the Claude Financial Data Analyst, the chat application in Anthropic's claude-quickstarts repository.

The app takes three kinds of upload. Text and code files are accepted, including .txt, .md, .html, .py and .csv among others, which covers her notes and a spreadsheet exported as .csv. Images are accepted as well. PDF documents come with a condition: only regular PDFs containing text work, and scanned documents are not supported. Her annual report qualifies because it holds real text, while the scanned PDF statements fall outside what the PDF upload handles.